**Q: Connector file upload and download counts are null in my Claude analytics response. Why?**

Four conditions make `connector_file_download_count` and `connector_file_upload_count` null in `GET /v1/organizations/analytics/users`. The organization has a customer-managed encryption key, the row is filtered by project (a `project_id` filter), no covered day was measured, or the value cannot be read for the request.

Check your dates as well. Both fields, which count a user's completed connector file downloads and uploads, are counted from 2026-12-14. A date range that starts before then covers only the days since, so a window opening on 2026-12-01 reflects transfers from 2026-12-14 onward. The endpoint is for Claude Enterprise plans and needs an API key with the `read:analytics` scope.